**I copied `git.corp.example.com:8443` from `git.allowed_hostnames` into `git.private_hostnames` on self-hosted Claude Managed Agents. Is that the right format, and why are there two lists?**

Drop the port in the second list. Entries in `git.private_hostnames` are written as hostnames only, so use `git.corp.example.com`.

The lists do different jobs. `git.allowed_hostnames` says which Git hosts a session's repositories can be on. `git.private_hostnames` picks out the hosts from that allowlist that resolve to a private address. For any hostname missing from the private list, the server connects only to its public addresses. Note too that `git.private_hostnames` is file-only: it has no environment variable and belongs in the YAML settings file.